**Q: I'm reconciling our Claude API spend against request logs. Some requests ended in a refusal with nothing written. Should those appear as charges?**

It depends on the date. On June 2, 2026, the Claude API stopped billing for a request that returns this stop reason without Claude having generated any output:

```
stop_reason: "refusal"
```

Both conditions must hold: the request ended in a refusal, and no output had been produced. A refusal that came after Claude had already generated some output falls outside this rule. When you reconcile, separate empty refusals from partial ones, and apply the rule only to requests made after the change took effect.